The install scope check is a step that the litigation-legal plugin's `/cold-start-interview` skill runs before its orientation. If Claude notices that the working directory is inside a project rather than the user's home directory, it warns once that the plugin may be project-scoped, meaning it can read only files in the current directory. The user must confirm before setup proceeds: continue with project scope and move files into that folder, or pause to reinstall user-scoped as QUICKSTART.md describes. In the home directory, the check is skipped silently.